**Q: Claude Code gives me a 403 as soon as I continue a conversation from my previous team's organization. Will picking a different model get around it?**

No. In Claude Code and the Claude Agent SDK, continuing a conversation that came from another organization can return a 403 error on any model, so changing the model doesn't fix it. What has to change is the credential: use one from the organization where the conversation came from.

Do it in this order. First unset any key or token that belongs to a different organization, because a leftover one can override your other credentials. Then authenticate with the original organization and continue the conversation.